Anthropic's P-384 certificate change, announced on December 18, 2026, covered three services: the Claude API, the Claude Console, and claude.ai. Their TLS (Transport Layer Security) certificates were moving to P-384 keys. Most clients need no changes, with two exceptions. Teams that pin Anthropic's certificates should check their pins. Clients or proxies that use TLS 1.2 without P-384 need either TLS 1.3, which is recommended, or P-384 enabled.